An analyst at a software company has a monthly report due on how the firm's content is doing in AI search, and she asks which parts of her AirOps data she could reach from Claude. The AirOps plugin for Claude, listed in the Claude marketplace under the tagline "Craft content that wins AI search", has two groups of tools that match her task.

For prompts and analytics, it includes `list_aeo_prompts`, `get_prompt_answers` and `query_analytics`. For pages, it includes `list_pages`, `get_page_details` and `get_page_prompts`. These six make up half of the twelve tools on the listing, which names AEO analytics among the things the plugin gives access to, together with workspaces and Brand Kits. She connects it with the listing's "Add to Claude" link.